**Q: We enabled Slack and Salesforce for Claude org-wide last week, so I figured people were all set. Several say Claude can't see their data. What did we miss?**

Most likely they haven't authenticated their connectors. Enabling a connector, Claude's link to a tool like Slack or Salesforce, is the admin's step. Each user still links their own account, unless you set up managed authorization through your identity provider. Until that happens, Claude can't reach the tools and data their work depends on. Also confirm that each user's role includes the connector. Anthropic advises planning a dedicated connector authentication moment instead of leaving it to chance: put a 10-minute calendar hold on launch day, or arrange a rotation of teammates who are available to help with setup.